Support staff at a bike rental app ask for a new capability for Claude in Slack. The developer adds it through the API and gets a success response, yet Claude in an ongoing session still can't use it.

That matches the behavior of plugin updates in the Claude Tag API, a beta for Claude Enterprise organizations only. Plugins belong to a Bundle, which is attached to Slack channels or workspaces. After Update Bundle Plugins changes the list, sessions that start afterward use the new version. A session that keeps running doesn't gain an added plugin, so the developer should test in a newly started session.

Removal has a matching gap: a running session might keep a plugin that was taken out. A successful update doesn't prove that the plugin is gone from sessions already underway.